A hotel chain's booking assistant is built on the TypeScript Claude Agent SDK. Marek, its developer, glues the house policies and the current guest's reservation into one template string and passes it as the custom `systemPrompt`. The policies never change, yet they miss the prompt cache whenever a new guest writes in.

The single string is the cause. Any change to the reservation text changes the whole system prompt, so the unchanged policies miss the cache along with it. Prompts that mix instructions identical on every request with per-request context, such as a customer or a ticket, are the intended case for `SYSTEM_PROMPT_DYNAMIC_BOUNDARY`. Marek passes an array instead:

```typescript
systemPrompt: [housePolicies, SYSTEM_PROMPT_DYNAMIC_BOUNDARY, reservation]
```

The Python SDK has no array form. Claude Code v2.1.334 or later is required outside the Claude API and Claude Platform on AWS, and whenever pre-release capabilities are off.